# Briefing: Preparing a Zoom User OAuth App

**Subject.** What a developer sets up before users can connect their Zoom accounts, according to the Authentication Guide in the Zoom plugin from Anthropic's knowledge-work-plugins repository.

**Registration.** The app is created in the Zoom App Marketplace by clicking **Develop** → **Build App** and selecting **OAuth**. Configuration covers redirect URI(s), required scopes and app information. A redirect URI is the address to which Zoom returns the user after authorization.

**The link users follow.** The app builds an authorization URL in this form:

```
https://zoom.us/oauth/authorize?response_type=code&client_id={clientId}&redirect_uri={redirectUri}&state={state}
```

| Parameter | Rule |
|---|---|
| `response_type` | Fixed at `code` |
| `client_id` | The client ID of the OAuth app |
| `redirect_uri` | Must match a registered URI |
| `state` | A random string, used for CSRF protection |

The `redirect_uri` rule ties the link back to registration: the value in the URL has to correspond to a URI configured for the app in the Marketplace.

**What happens at run time.** The flow has seven steps, shared among three parties. The user starts it by clicking "Connect to Zoom", and the app responds by redirecting to the authorization URL. Next the user grants permission, after which Zoom redirects to the app's callback with a code. The last three steps belong to the app: it exchanges the code for an access token, uses that token for API calls, and refreshes the token when it expires.